**`ModeAgent.set_mode()` and its two silent cases**

`ModeAgent.set_mode()` records whether multiagent fan-out should be on for the next user turn in Anthropic's Python orchestration mode example for the Claude API (`claude-opus-5-6`). It contacts no API.

```python
if mode_on == self.mode_on:
    return
if not mode_on:
    if self._mode_announced:
        self._exit_pending = True
else:
    self._exit_pending = False
self.mode_on = mode_on
```

Two toggles never produce `MODE_EXIT`, the notice that the mode has ended. One is disabling a mode that was not yet announced. The other is disabling an announced mode and re-enabling it before the next turn, which clears the pending flag. Notices travel as mid-conversation system messages, on supporting models and platforms.